**Will Gradle plugins and Composer resolve if I enable package managers, or is it just pip and npm?**

Both ecosystems are covered. With `limited` networking in a Claude Managed Agents (beta) cloud environment, `allow_package_managers` set to `true` adds these registry hosts to those in `allowed_hosts`. Anthropic maintains the list and can change it.

- Java: `repo1.maven.org`, `repo.maven.apache.org`, `services.gradle.org`, `plugins.gradle.org`, `plugins-artifacts.gradle.org`
- PHP: `packagist.org`, `repo.packagist.org`
- Ruby: `rubygems.org`, `index.rubygems.org`
- Rust: `crates.io`, `index.crates.io`, `static.crates.io`, `static.rust-lang.org`
- Go: `proxy.golang.org`, `sum.golang.org`
- Python: `pypi.org`, `files.pythonhosted.org`
- Node.js: `registry.npmjs.org`, `registry.yarnpkg.com`, `nodejs.org`
- Ubuntu (apt): `archive.ubuntu.com`, `security.ubuntu.com`, `ppa.launchpad.net`

The same setting opens code and container hosts, and a successful prompt injection could use any allowed host to copy files out.